A developer at a law firm runs a nightly export of staff Cowork conversations, newest message first. One enormous conversation fails with a 400 every time, and the retry loop never gets past it.

The export uses the Claude Compliance API endpoint for local sessions (those on users' machines), available only to Claude Enterprise organizations: `GET /v1/compliance/apps/sessions/local/{session_id}/messages`. On a very large session, it can answer 400 with a message that the page is too large to read. That request should not be retried.

Because the failing request used `order=desc`, the fix is to read this session oldest first from its first page. Send neither `order` nor `page`, and set the client's request timeout to at least 5 minutes.

```bash
curl --fail-with-body -sS \
  "https://api.anthropic.com/v1/compliance/apps/sessions/local/clls_01HxKpLmNoPqRsTuVwXyZaBc/messages" \
  -H "x-api-key: $ANTHROPIC_COMPLIANCE_ACCESS_KEY" \
  -H "anthropic-version: 2026-10-21"
```